**Moving a summarizing agent to Bedrock's Messages API**

An agent that requests its own conversation summaries on the Claude API with Claude Opus 5.6 or Claude Sonnet 4.6 won't find those models listed for the feature on Amazon Bedrock's Messages API. The models offered there are Claude Haiku 5.5; Claude Sonnet 5 and 5.5; Claude Opus 4.7, 4.8, 5 and 5.5; Claude Mythos 5 and 5.1; and Claude Fable 5 and 5.1. For each of them, the status of on-demand compaction (the `compaction` parameter, beta `compact-2026-09-04`) is beta.